File names, line numbers and estimated performance impact are what one example request asks a performance-analysis agent to include with its recommendations, as a way of defining output expectations. A companion example supplies project context: it says the project uses React and TypeScript, so a code review agent should check React best practices and TypeScript type safety. Both examples show details worth stating when asking Claude to generate an agent, and both are tips in plugin-dev's AI-Assisted Agent Generation Template in the anthropics/claude-plugins-official repository.